Under 300 words for an informational query, with a lack of substance, marks a page as thin content, meaning it has too little depth to rank. Going 12+ months without an update marks a page as a freshness problem, since it may be losing rankings. Both thresholds are used in the content gap analysis step of the `/seo-audit` skill in Anthropic's Marketing plugin (anthropics/knowledge-work-plugins).